**Q: Where do the OTel variables go for Claude Code cloud sessions?**

For Claude Code sessions in Anthropic-hosted cloud environments, you have two choices. The first is the `env` block of your organization's server-managed settings, which does not configure Claude Tag sessions. The second is the environment variables of a particular cloud environment, which affect only sessions running there and do reach Claude Tag. Either way, set `CLAUDE_CODE_ENABLE_TELEMETRY` plus the `OTEL_*` variables that describe your OpenTelemetry export. An `env` block could look like this:

```json
{
  "env": {
    "CLAUDE_CODE_ENABLE_TELEMETRY": "1",
    "OTEL_METRICS_EXPORTER": "otlp",
    "OTEL_LOGS_EXPORTER": "otlp",
    "OTEL_EXPORTER_OTLP_PROTOCOL": "http/protobuf",
    "OTEL_EXPORTER_OTLP_ENDPOINT": "https://collector.example.com"
  }
}
```

The collector must be served over `https://` on port 443, and credentials don't belong in an environment's variables.